An engineer at a ticketing startup has to add one more action to a TypeScript server built on v1 of the MCP TypeScript SDK. She wants to know where the action's name goes, where its inputs and outputs are declared, and where the working code sits.

Anthropic's mcp-builder Node/TypeScript guide for v1 answers with `server.registerTool`, which takes three arguments: the tool name, a configuration object and a handler.

```typescript
server.registerTool(
  "tool_name",
  {
    title: "Tool Display Name",
    description: "What the tool does",
    inputSchema: { param: z.string() },
    outputSchema: { result: z.string() }
  },
  async ({ param }) => {
    const output = { result: `Processed: ${param}` };
    return {
      content: [{ type: "text", text: JSON.stringify(output) }],
      structuredContent: output
    };
  }
);
```

The configuration object holds fields such as `title`, `description`, `inputSchema` and `outputSchema`, with Zod's `z` describing each value. The handler is an async function that receives the input parameters, here `param`. The guide is for projects already on v1.